Checking an instruction's origin before acting on it is the behavior Anthropic's extra defense layer encourages during desktop control. If tool output such as a screenshot seems to carry an injected command, the model is steered to verify whether the developer actually gave it. Developers still need isolation, allowlisted domains and a human confirming significant decisions, since the layer doesn't replace them. The scanning is automatic with the computer use tool and is done by prompt injection classifiers.